Whether an omitted setting survives an agent update in Claude Managed Agents (beta) depends on the type that the agent has at the time. If it is already `multiagent_20261001`, the stored value is kept. If it is still `coordinator` and the update changes the type, defaults apply: an agent with two listed subagents and an advisor that sends only the new `type` ends up with an empty `subagents.predefined_agents` list and a disabled `advisor`. The cause is that the move to `multiagent_20261001`, a type not available on Amazon Bedrock, replaces the whole `multiagent` block.